Anthropic's guide "Using LLMs to secure source code," dated May 27, 2026, recommends patching vulnerabilities through test-driven development. Before any fix is written, the team adds a new test that fails against the existing code. The fix is then implemented, and the team confirms that the same test now passes and that nothing else has broken. The guide warns that a fix shipped without such a test can silently regress, and that proving afterward that the bug was real can be hard.